**Q: Our bootstrap server and our inference gateway are on different origins, and Claude Desktop on 3P never picks up the gateway URL from the bootstrap response. What's dropping it?**

Origin pinning is. The key `inferenceGatewayBaseUrl`, the full URL of the inference gateway endpoint, is origin-pinned: a URL that a bootstrap server delivers must share the origin of `bootstrapUrl`, or Claude Desktop drops it.

There are two ways out. The limit is lifted when `bootstrapOidc` is set. It also never applies to a value set in an MDM profile, the local configuration file or the Enterprise Admin Console. A bootstrap-delivered value may still need user approval, since this key is also consent required.